# Decision Guide: Should You Connect Read AI to Claude?

Read AI is a meeting intelligence platform and AI notetaker listed in the Claude marketplace. Four questions cover what its listing says about uses, data handling, folders and cost of entry.

**Does your work match the suggested uses?** The listing proposes updating your CRM with call notes, drafting follow-up emails from a sales call, recapping a week of standups, converting a customer interview transcript into product requirements, and prepping for an upcoming meeting with context from the previous one. Each of these is meant to happen inside Claude.

**What are other people in the meeting told?** Read AI's listing says that the product is built consent-first and that participants receive notice when meetings are captured. It further claims that meeting data is handled under enterprise-grade privacy, security and compliance controls, naming SOC 2 Type II.

**Do you want to work with folders?** Nine of the listed tools have "folder" in their names. Three begin with "get" or "list": `get_folder`, `list_folders` and `list_folder_items`. Another three are `create_folder`, `update_folder` and `delete_folder`. The last three are `add_folder_items`, `remove_folder_items` and `share_folder`.

**What kind of account do you need?** You must have a Read AI account before using it in Claude. A paid subscription is not a condition, since free plans and paid plans both work.